Three times now, a developer at a malware-unpacking service has generated a new Anthropic URL for the same customer, expecting the latest to overwrite the old connection. The customer linked their research subsidiary's organization during a trial and wants headquarters linked.

A new Claude Platform enrollment link can't do that alone. A user profile, the ID on that customer's Claude API requests, links to one Anthropic organization. While the subsidiary holds it, the Verification Portal answers **This partner profile is already linked to a different organization** and links nothing.

The order of steps matters:

1. An admin or owner of the subsidiary's organization unlinks the profile under **Linked accounts** in the portal.
2. The developer creates a new enrollment link and sends it to the customer.
3. An admin or owner of the headquarters organization opens it and links the profile.